**Q: URL for updating a telemetry destination on Claude Platform on AWS? Where does the region go?**

The region goes in the hostname. For the beta Update a Telemetry Destination operation on Claude Platform on AWS, POST to this address:

```
https://aws-external-anthropic.$AWS_REGION.api.aws/v1/organizations/telemetry_destinations/$DESTINATION_ID
```

Substitute your AWS region for `$AWS_REGION`; it sits between `aws-external-anthropic.` and `.api.aws`. Replace `$DESTINATION_ID` with the ID of the destination you want to change, which starts with `tdst_`. A telemetry destination is the OTLP/HTTP endpoint that receives exported OpenTelemetry spans.

Everything after the hostname matches the path that the direct Claude API uses at `api.anthropic.com`. The same region value appears again when you sign the request with AWS SigV4, in curl's `--aws-sigv4 "aws:amz:$AWS_REGION:aws-external-anthropic"` option.